**Dynamic workflows: when to choose them**

A dynamic workflow is a Claude Code feature in which Claude writes a JavaScript script that orchestrates subagents. It is the right choice over a single agent or subagents in three situations: the task outgrows one context window (many items, many sources), it needs verification that can't be skipped, or it is a process that will be repeated. The cost is tokens, since many subagents use substantially more of them.